A hobby gardener is building a small project around an ESP32 board and wants a picture showing how the wires connect. She is unsure whether a drawing tool meant for circuits covers boards like hers or only simple classroom examples.

The Circuit Diagram Maker plugin in the Claude marketplace includes a component named circuit-diagram-maker, and its description covers her case. It is for use when someone wants a circuit diagram, a schematic or a wiring diagram drawn. The examples given include a battery with a switch and an LED, resistors in series and in parallel, and circuits with an Arduino, ESP32 or Raspberry Pi. With the plugin added, she describes her circuit, and Claude draws the parts, values and wires with the usual symbols as a file to print. The listing warns that the drawing is not tested or checked for safety.